**How do you learn whether Claude accepted your Azure key?**

It depends on the product. Claude Enterprise runs its check right after you click **Add**, taking 30 seconds at most, and ends with either **Encryption key configured.** or **The encryption key couldn’t be added.** Claude Platform has you start the test yourself: in the **Encryption keys** list, **Verify** beside the key returns **Connected** on a pass and **Connection failed** otherwise. These are the result messages for customer-managed encryption keys (CMEK).